# Decision guide: wildcards for embedded sites in MCP Apps

An MCP App in Claude that frames a website declares the site's origin in `_meta.ui.csp.frameDomains`. An entry can be an exact `https` origin such as `https://editor.example.com` (default HTTPS port), an origin with a port such as `https://editor.example.com:8443`, or a subdomain wildcard such as `https://*.example.com`, which reaches hosts below `example.com` at any depth.

**Is the connector custom, meaning a user added it by URL?** Skip wildcards and declare each site on its own.

**Is it a directory connector with a Verified listing?** A wildcard's reach depends on the origins that the listing allows. When the listing holds the same wildcard or a wider one, the entry matches every host below the domain. When the listing is narrower, the entry matches only the listed origins that fall under the wildcard. Under a Community listing, Claude blocks the origin.

**Does the view embed the bare domain too?** `https://*.example.com` leaves out `example.com`, so add `https://example.com`.

**Do the subdomains use another port?** Attach it to the wildcard, as in `https://*.example.com:8443`.

**Can a narrow declaration restrict the view?** It shouldn't be relied on for that. The list Claude reports to the view may include origins that the listing allows and that the view didn't declare. Claude can nonetheless restrict a view to its declared origins, so each embedded origin still belongs in the declaration.

**Is a wildcard safe in the site's `frame-ancestors` header?** It isn't safe for the sandbox host, the host that serves the view. Writing `https://*.claudemcpcontent.com` opens the site to framing by other connectors' MCP Apps, so list the exact sandbox host only.